When a safety check declines a Messages API request, the response still has HTTP status 200, so code should read `stop_reason` before the content. This behavior, called a classifier refusal, is available on three Fable models (Claude Fable 5.2, 5.1 and 5), two Mythos models (Claude Mythos 5.2 and 5.1), three Opus models (Claude Opus 5.6, 5.5 and 5), two Sonnet models (Claude Sonnet 5.6 and 5.5) and Claude Haiku 5.5 when the platform is Amazon Bedrock (bedrock-runtime).